**To keep history tidy, my agent filters each reply before adding it to `messages`. Anything to watch now that our `anthropic` Python tool runner uses server-side compaction?**

Yes, that filter is the risk. With server-side compaction (beta `compact-2026-01-12`, edit type `compact_20260112`), a message's content can include compaction blocks, and a filter that keeps only some block types will drop them. When the loop around `client.beta.messages.tool_runner()` rebuilds `messages` itself, it must append the full `message.content`, compaction blocks included.

Go through every spot where your code copies a reply into the history and remove any step that picks out particular blocks. This check belongs with the 1.x migration away from `compaction_control`, and it concerns loops that construct the `messages` list on their own, as yours does.